`approve()` is a name a developer might give the function that decides paused tool calls in a Claude Managed Agents client; the developer writes it, and it is not an Anthropic Java SDK method. It looks at the tool-use event and returns allow or deny, either by asking a person or by applying the application's own rule. For an unattended run it should return deny. Below, `confirm` is a helper that sends the tool confirmation event through the beta API.

```java
var ask = Optional.of(BetaManagedAgentsAgentEvaluatedPermission.ASK);
var call = event.asAgentToolUse();
if (call.evaluatedPermission().equals(ask)) confirm.accept(call.id(), approve(event));
```